Cerebrium Skills is a plugin listed in the Claude marketplace at claude.com/marketplace/plugins/cerebrium-skills. It provides two things: the official Cerebrium agent skills and a hosted docs MCP, where MCP stands for Model Context Protocol. The listing's description opens with the words "Official Cerebrium agent skills and hosted docs MCP" and the page carries an "Add to Claude" button for adding the plugin.